A team building a contract-review tool on Claude keeps the encryption keys for its databases in its own cloud account. It would like the same control over the data that Anthropic holds: a key the team owns and can switch off itself.

On Claude Platform, a customer-managed key (CMEK) does this. Anthropic encrypts your data with a key that lives in your own key management service. Three services are supported: AWS KMS, Google Cloud KMS, and Azure Key Vault. The team creates a key in whichever of these it already uses, registers the key with Anthropic, and attaches it in the Claude Console to each workspace that should use it. Because the team holds the key, it can also disable it, and within about an hour of that Anthropic can no longer decrypt the data the key protects.